The manager-report skill in the Common Room plugin qualifies three of its coaching flags. A rep with no actions in the 8-week context before the last two weeks is called "new or returning", since that context can't separate a new rep from one back after a long gap, and is not flagged for low numbers. Backlog growing applies when `tasksOpen` rises week over week while tasks done fall; open-task totals are often whole segments assigned automatically, so change matters, not size. A value over 10× the rep's own weekly average usually means bulk or automated activity, and Claude is told to say "verify before reading as performance".